Omar teaches a workshop on the Model Context Protocol (MCP), and students ask how to tell that a feature is being phased out and how long it lasts.

SEP-2577, created 2026-04-14 and Final, adds a warning block right after the title of the draft specification's Roots, Sampling and Logging pages. The Roots version reads:

```mdx
<Warning>
**Deprecated**: The Roots feature is deprecated as of this specification
version. It will remain fully functional in all specification versions released
within one year of the <YYYY-MM-DD> release. Each of those versions will
continue to support it for one year after its own release.
</Warning>
```

The Sampling and Logging blocks change only the feature name. Omar explains the two windows: one year of releases that include the feature, then one year of support per release. The second assumes a support policy proposed in a separate SEP. The current specification remains authoritative.